**Q: New to this. How do I teach Claude a procedure inside my plugin, and where does the file go?**

Write a skill, which tells Claude when and how to do a task. In a Claude plugin it lives at `skills/<skill-name>/SKILL.md`, such as `skills/file-expense/SKILL.md`. Put `name` and `description` frontmatter between `---` lines, then the instructions:

```markdown
---
name: file-expense
description: File an expense report. Use when the user mentions a receipt, reimbursement, or expense, or asks to submit spending for approval.
---

To file an expense:

1. Ask for the receipt if the user hasn't attached one, and read the amount, date, merchant, and currency from it.
2. Call the expenses connector's `create_report` tool with those fields.
```

Step 2 calls a tool from the plugin's MCP connector. If your plugin has no connector, leave tool calls like that out.